Claude never reaches a marina's berth-booking tools, although the connector inside the marina's network is running. The developer realizes that no certificate authority was ever added on Anthropic's side, and wonders whether a private key must be uploaded too.

An MCP tunnel in Claude Enterprise relies on a TLS session from Anthropic to your proxy. In that session, Anthropic verifies the proxy's server certificate against the tunnel's certificate authority (CA) certificates. Only CA certificates that aren't revoked or expired count, and Anthropic doesn't connect at all to a tunnel that has no CA certificate.

The marina's tunnel needs a CA certificate that is current and unrevoked, and the proxy needs a server certificate that verifies against it. No private key is handed over: the private keys of the CA and of the server certificate stay with you.